An IT administrator at a school district wrote a script to change how incoming calls are handled across the offices. The update request keeps getting rejected, and he cannot tell which part is wrong.

For a failing call handling API patch, the Zoom Phone troubleshooting guide in the Zoom Plugin offers four checks. The plugin is a partner-built Claude plugin kept in the anthropics/knowledge-work-plugins repository.

1. Confirm that the `extensionId` target type is correct.
2. Confirm that the payload subsetting matches the endpoint context.
3. Confirm that phone numbers are in E.164 format where it is required.
4. Confirm that enum and action values are valid for the current API version.

The first check covers what the request targets, and the other three cover what it sends. Because the fourth depends on the version, the administrator should compare his values with the current API version and not with an older script.